# Two ways to deploy a corrected MCP tunnel domain or ID

An MCP tunnel in Claude Enterprise has a setup component that stores the tunnel domain and ID at its first run. When one of those values turns out to be wrong, editing the configuration is only the beginning: the corrected value then has to be deployed. How that happens depends on where the install's server certificate came from. There is one procedure for a certificate you supply and another for a certificate that setup issues. An operator carries out only the matching one and then tests the tunnel with a tool call.

**A certificate you supply.** Setup doesn't run at all under this option. Every install made with `kubectl apply` falls into this category. The work centers on the certificate itself: check it against the correct domain, and renew it for that domain if a check fails. Docker Compose operators add one more comparison by printing the names in each host's certificate:

```bash
sudo openssl x509 -in data/tls.crt -noout -ext subjectAltName
```

**A certificate that setup issues.** Here the stored domain must be removed and setup run again. This holds even when the domain was right and only the tunnel ID was mistaken. A valid setup token isn't required for this run unless you obtained one for the correct tunnel. Should setup fail, fix the setup error and repeat the command or sync.

For a research preview tunnel in claude.ai (its page shows a **Beta** badge or **Beta token**, or lacks a **Connect tokens** section), both procedures apply only on release 3.0.0 or later.